Pressing the up arrow and Enter every few seconds is how one developer follows her travel-itinerary agent: she reruns the command that lists the session's events and looks for anything new. She would rather leave one window open and see activity the moment it happens.

The `ant` CLI has a streaming command for watching a Claude Managed Agents session while it runs:

```bash
ant beta:sessions:events stream \
  --session-id session_01JZCh78XvmxJjiXVy3oSi7K \
  --format jsonl
```

This writes each event to stdout as it arrives, so the manual reruns are no longer needed. The `--session-id` value is the `id` from the output of `ant beta:sessions create`. For reading the conversation after the agent has replied, `ant beta:sessions:events list` remains the command to use; `stream` is the one for a session in progress.